**Q: How do I read mitochondrial percentage plotted against counts, and does plotting it against genes add anything?**

Expect a negative correlation between counts and mitochondrial percentage (MT%), because dying cells have fewer counts. That guidance comes from the scverse QC guidelines in the single-cell-rna-qc skill of Anthropic's bio-research plugin, which also flag two patterns in this scatter plot. Vertical stratification may indicate batch effects, and cells that have both high counts and high MT% are suspicious. The genes-vs-MT% plot is similar, although its correlation is often weaker. It is useful for identifying cells with gene detection issues.